A developer running a hotel booking assistant hears from guests that replies "take a while," and she wants a precise name for what to investigate. On the Claude API, that delay is called latency: the time the model takes to process a prompt and generate an output.

Latency has more than one cause. The size of the model influences it. So does the complexity of the prompt, which in her case includes room descriptions and cancellation rules. A third factor is the underlying infrastructure that supports the model and the point of interaction.

Because these factors differ, she should look at each one before changing anything: which Claude model the assistant calls, how complex its prompt is, and what infrastructure the request depends on. The wait a guest notices can reflect any of them.